**Is a summary all I get after compaction?**

*I assumed that turning on threshold compaction means every earlier turn gets boiled down, including the one the user just read. Is that unavoidable?*

It is avoidable. Threshold compaction, the beta Messages API feature of the Claude API (edit type `compact_20260112`, header `compact-2026-01-12`), summarizes older context when input tokens reach a trigger and puts the summary in a `compaction` block. From there you have two ways to carry on. The first continues from the summary alone: you append each response to your history and keep sending requests. The second keeps recent turns verbatim: you set `"pause_after_compaction": True` in the edit, then place those turns after the `compaction` block. Choose the second when the exact wording of the latest exchange has to survive.